Someone who wants Claude to read source material from a folder on their computer and place a completed report back in that folder can do so by picking the folders Claude is allowed to read and write. Finished deliverables land directly in the chosen folders. This capability is called file access, and it belongs to Claude Cowork, the agentic product for multi-step tasks on paid Claude plans. For local files it needs the Claude Desktop app on macOS, Windows, or Linux, where Linux support is in beta.